The report template is still empty, and that bothers the freelancer hired to check the scored tests for a museum-guide chatbot on the Claude API. He read the runner and grader code, sampled the cases, and recomputed the headline number from the per-case `grade` values. Everything held up. He is tempted to dress up a few stylistic quibbles so that the client sees value for the fee.

Anthropic's eval health checklist, which covers how to audit an eval (the cases and scoring used to compare models, prompts or configurations), treats this outcome as legitimate. An audit that finds nothing wrong is a valid result, and concerns should not be manufactured to fill the page. Saying when things are fine is part of the job.

He sends a short note that states what he checked and says that the eval looks sound for the comparison the museum wants to run.